Tier Design, a section of the math teacher plan in the `k12-lesson-differentiation` skill (anthropics/k12-teacher-skills), must be one `table` block and never three labeled paragraph stacks. Its columns are Below (Group A), At (Group B) and Above (Group C). Its four rows are Grounded in; Scaffolds / extension, limited to 25 words per cell; Conferring move, with one specific prompt per tier; and Worksheet tasks, limited to 40 words per cell. A cell may hold "—" where a field does not apply to that tier.